Handed three small changes to a fork, a freelance developer needs to find where the agent posts its comments, where it saves its work, and where the cloud resources are declared. The fork comes from riv2025-long-horizon-coding-agent-demo, the archived AWS re:Invent 2025 coding agent, whose supporting files each have one job.

`src/github_integration.py` wraps the GitHub API: it posts comments, manages labels, uploads screenshots, and creates and updates issues. Commit and push logic lives in `src/git_operations.py`, which handles periodic commits to the `agent-runtime` branch. `src/cloudwatch_metrics.py` provides heartbeat metrics for health monitoring. The cloud resources are in `infrastructure/lib/claude-code-stack.ts`, an AWS CDK stack that defines ECR, S3 buckets, CloudFront distributions and IAM roles.

All management commands sit in the `Makefile`, including `launch`, `reset`, `deploy-infra` and `show-config`. They run as, for example, `make show-config`.